Timing problems arise when the companies in a comparable company analysis have different fiscal year ends, which makes mismatched year ends a warning sign. Placing pure-play businesses beside conglomerates is another, and so is calling companies "comps" when their business models differ materially. Anthropic's comps-analysis skill, published in the financial-services GitHub repository, groups these three problems under comparability issues.